Every session on the remote build machine, release manager Hana approves the same Microsoft 365 action again, even though she chose the permanent option last time. Her other company tools remember her answer.

Her Claude Desktop version matters here. From Claude Desktop 20.10192.0, Code sessions on an SSH host in Claude Desktop on 3P can keep **Always allow** for tools of the organization's `managedMcpServers` when the connection uses the device's OpenSSH client, but that rule leaves out built-in connectors' write tools. In Claude Desktop 20.24353.0 or later, the app also keeps **Always allow** on an SSH host for write tools of the built-in Microsoft 365 connector.

It applies only to the write tools that offer that choice. Hana needs version 20.24353.0 or later, and then selects **Always allow** when the prompt presents it.